Building a tool result by hand, adding an extra message after a turn, and resending a request after rejecting Claude's answer all go beyond what an automated tool loop does by default. With the tool runner in the Claude SDKs (beta), all three rely on the same move: while your loop body is running, change the messages that the runner holds. No single method name covers every SDK, since the call differs by language. This technique is known as taking over message history.